An outdoor cinema's rain-check bot asks its forecast provider about "San Francisc o, CA". Its code trims each streamed piece of a tool argument and puts spaces between them, assuming that each piece is a whole word.

In a Claude Messages API stream, a tool argument fragment looks like this:

```json
{"type":"content_block_delta","index":1,"delta":{"type":"input_json_delta","partial_json":" Francisc"}}
```

A `partial_json` value is a partial JSON string. It may be empty, and it may cut a word in half. The strings for one block's `index` must be joined in order, unchanged:

```python
parts = ["", "{\"location\":", " \"San", " Francisc", "o,", " CA\"}"]
"".join(parts)  # {"location": "San Francisco, CA"}
```

Parse the joined string once `content_block_stop` arrives for that index, or use the SDK's streaming helpers. For a strict tool call, the input might arrive all at once and that stop event might not come. Run the tool only when the stop reason is `tool_use`.